A recruiter wants Claude to follow her team's writing conventions in the hiring channel in Slack. She has been pasting the same reminder into every request and assumes that a lasting change requires an admin.

Often it doesn't. Claude Tag's replies in Slack carry a `Configure` link in their footer. Channel members who belong to the Claude organization can use it to change that one channel's `How Claude participates` choice (ambient or mention-only), its instructions and its plugins. The recruiter opens the link and adds her conventions to the channel's instructions. Two exceptions apply. Grid-shared channels have no `Configure` link, and an Owner or a Claude Tag admin (an Enterprise role with the `Claude Tag Admin` permission) can block member edits to this page.